**`wslInheritsWindowsSettings`**

`wslInheritsWindowsSettings` is a Claude Code managed settings key that lets administrators control Windows Subsystem for Linux (WSL) installs from Windows. Set it to `true` in the machine-level Windows policy or file, alongside the other keys that connect Claude Code to Claude for Government (early access), such as `forceLoginMethod`, `forceLoginGatewayUrl` and `env`. Claude Code inside WSL then reads the Windows settings first and needs no file inside the distribution.

```json
"wslInheritsWindowsSettings": true
```